A two-person team runs a recipe-planning app whose MCP server lives on one virtual machine. They want Claude Platform to reach it through a tunnel, they already use Docker, and they worry about what happens if that single machine goes down.

The Docker Compose deployment of MCP tunnels for Claude Platform (in research preview, with access by request) suits this setup. It installs the tunnel stack, including the `cloudflared` and `mcp-proxy` services, as hardened containers on a single host. When availability starts to matter, the team can replicate the same configuration across multiple hosts.

Anthropic offers the compose setup as one reference approach. Adapting it to meet the organization's security requirements is the responsibility of whoever operates it, so the team should review the compose file against their own standards before relying on it.